**Agent runs autonomously, touches only a narrow set of resources, no per-step approval. Is Claude Code's system prompt OK for that in the Claude Agent SDK?**

A custom system prompt is the better fit. Claude Code's prompt, available in the SDK as the `claude_code` preset, assumes that a human is in the loop and that a full toolset is accessible. An agent that runs without a human approving each step, or that operates on a narrow set of resources, has a different permission model from the one the preset assumes.

When you supply a custom string, the SDK sends nothing but your text, so replace the tool guidance and safety instructions the agent still needs. Note that unattended coding automation, such as a CI job fixing lint errors or reviewing diffs, still fits the preset.